**Q: Are subdomains included automatically in `allowed_hosts`, the way I'd expect from a domain filter?**

They aren't. As the October 7, 2026 release notes described for Claude Managed Agents environments with `limited` networking, an `allowed_hosts` entry matches one exact host unless it starts with `*.`. This pairing is therefore a mismatch:

```
allowed_hosts:   ["example.com"]
allowed_domains: ["docs.example.com"]
```

`docs.example.com` is not within `["example.com"]`. When an enabled web tool's `allowed_domains` holds such an entry, creating the session fails with a 400 error, and so does a session update that adds it. Add `docs.example.com` to `allowed_hosts`, or drop it from `allowed_domains`.